**Q: My conversation just compacted, and the reply has a compaction block and then a thinking block. What can the next request safely contain?**

Send the reply back with a new user turn and leave the tools and system prompt alone. Anthropic tested this on November 9, 2026, on the Claude Messages API with Claude Opus 5.5 and Claude Fable 5.2: adaptive thinking, `high` effort, no caching, one tool defined, `prefix_mismatch_behavior` set to `"error"`, and compaction (which summarizes the conversation at a token threshold) triggering at 50,000 tokens. Returning that reply plus one new user turn succeeded. Adding a tool to `tools`, or rewording the system prompt, got a 400 error on that request. The result comes from one compacted conversation per model.